**Flags section of the drift analysis in Claude for Financial Advisors: what's in it?**

Six items make up the "Flags" section of the portfolio-rebalance-review drift-analysis template in Anthropic's Claude for Financial Advisors plugin: band breaches, cash drag, concentrated positions, style drift within an asset class, reference on file, and open data-quality items. Most have a fixed wording for the empty case. Band breaches, cash drag and concentrated positions fall back to "none", while style drift within an asset class and open data-quality items fall back to "none identified". The reference-on-file line instead chooses between two statements about whether an investment policy statement (IPS) or stated risk tolerance exists.